**Process steps applied to a 30% sales drop**

Process steps, the specific steps a prompt gives Claude to follow, can widen an analysis. Take a request to analyze why a sales team's performance dropped 30% last quarter. Steps in the prompt can force Claude to consider market conditions, individual performance, organizational changes and customer feedback. Without specific direction, Claude might not naturally explore those areas.